A systems administrator is filing a provisioning request for the machine that will carry his Claude Code runners' traffic. To save money, he considers reusing one of the runner machines.

The Claude Code self-hosted Agent Proxy, which is in public beta, needs a Linux VM that is separate from the runners. Its CPU can be x86-64 or 64-bit Arm. Kubernetes has its own steps for running the proxy in a pod.

Before setup starts, he should collect the values that the steps ask for:

- the proxy's address and port
- the address range of the runners
- the network he connects from
- each host, port, and private certificate authority (CA) that sessions call

The proxy's address should be fixed, because the runners' egress rule and hosts entries name it.